Sending a GET or POST webhook request from a Claude chat is done with Webhooks by Zapier. Work on files and tasks can reach ten named apps: monday.com, ClickUp, Trello, Asana, Dropbox, OneDrive, Google Drive, Notion, Airtable and Google Sheets. The webhook requests and the file and task apps are both part of the Zapier connector offered in the Claude marketplace.